Literature reviews, evidence tables, and summaries prepared with Claude can be tied to sources that a reader is able to cite, with every paper linked on consensus.app. This is one of the listed uses of Consensus, the Claude marketplace connector that searches academic papers from Semantic Scholar, OpenAlex, and PubMed and returns the most relevant studies.